On devices that run standard Claude Desktop, an administrator may want to keep users from reaching **Use your Claude API account**, the screen that lets them enter an API key or sign in with Claude Console on their own. Starting with Claude Desktop 4.16336.0, a managed profile can shut off this Claude API account sign-in. The profile does so by giving the `deploymentMode` key the value `1p`.